Fallback credit, the Claude Platform beta for retrying a refused request on another model without paying to cache the conversation twice, appears in the `usage` object of the retry's response. It moves tokens between two fields. `cache_creation_input_tokens` goes down, and `cache_read_input_tokens` goes up by exactly the same number, so the sum of the two fields is unchanged by the credit.